**Q: Odd one on Claude Platform on AWS: I thought a flagged message with no stored copy always came back with null content, but a teammate insists it 404s. Who's right?**

Each of you is partly right. On Claude Platform on AWS or Claude Models on Google Cloud (Anthropic managed), a Safety Cases API read of a message that has no stored copy can return either a 404 error or a response with no content, where `details.content` is `null`. Your code should handle both outcomes.

A missing copy isn't the only explanation for a lasting 404 on those platforms. The error can also occur when you sent the message before message reads became available on your platform. If retrying later doesn't help, investigate the message another way, such as with your own logs.